**Q: Meeting summarizer on Claude. Input is transcripts plus linked web pages. Can instructions sneak in that way?**

Yes. Files, transcripts, and web pages can all carry hidden instructions, so content that Claude reads is a route for instructions that you didn't write. This is called indirect prompt injection.

If you want the summarizer to count as non-promptable on Claude Platform, which takes limits that your product enforces, protecting against hidden instructions is one of the guardrails on the instruction side. Do two things. Follow Anthropic's guidance on indirect prompt injection, and connect only the tools and data that the task needs. For a summarizer, review each connection: if producing the summary doesn't call for a given tool or data source, leave it disconnected.